The Opus checkpoint is a two-paragraph addition Anthropic provides for the system prompt of an Opus executor, such as `claude-opus-4-6`, that under-calls the Claude API's beta advisor tool. Its first paragraph tells the executor to consult the advisor model on design, architecture and risk questions. Its second is a "Hard rule" requiring an advisor call before the first state-changing action on a task.